An investment banking analyst is about to send a Python-generated valuation workbook to a managing director and worries that broken references will show up when it is opened.

For a standalone .xlsx file, the dcf-model skill in Anthropic's financial-services repository tells Claude to recalculate the model before delivery:

```
python recalc.py model.xlsx 30
```

Claude is to fix every error and keep going until the status reads "success". The standard is zero formula errors, which covers #REF!, #DIV/0!, #VALUE! and the like. This step belongs to files built with Python/openpyxl and no live Excel session. When the model is built inside Excel with Office JS, the skill says no separate recalc step is needed because Excel calculates natively.